**Elicitation in MCP**

Elicitation is the part of the Model Context Protocol (MCP) that lets a remote MCP server ask the person using Claude for input while a tool call is under way. A request takes one of two shapes. The first is a form, which Claude builds from a schema that the server sends. The second is a link, which the person opens in their browser. Elicitation support in Claude applies to MCP specification version 2026-07-28.